**Spacing out the interview questions on screen**

The generated interview questions appear in the notebook output piece by piece, with an extra line break after every piece. That layout comes from the last lines of the Claude Cookbook's Python notebook on Deepgram and Claude, published April 10, 2024. After the text blocks of the Anthropic Python SDK response are merged into `content`, the string is cut wherever two newlines occur together, using `content.split("\n\n")`.

```python
content = "".join(block.text for block in response.content if block.type == "text")
parts = content.split("\n\n")
for part in parts:
    print(part)
    print("\n")
```